**How to build up a Claude Code harness**

The harness is the ecosystem around the model in Claude Code. Anthropic's May 2026 article on large codebases names five extension points and says that the order of construction matters, since each layer builds on what came before. The steps below follow the order in which Anthropic lists them.

1. **Write CLAUDE.md files first.** Claude reads these context files automatically when every session starts. Put the big picture in a root file and local conventions in subdirectory files. They load whatever the task, so restrict them to what applies broadly or they can become a drag on performance.

2. **Add hooks.** These scripts run when events trigger them. Anthropic considers continuous improvement their more valuable use, beyond stopping mistakes. A stop hook can review a session and propose CLAUDE.md updates while the context is fresh, and a start hook can load team-specific context dynamically so nobody has to configure a module's setup by hand.

3. **Move specialized expertise into skills.** Through progressive disclosure, a skill loads only when the task calls for it. A security review skill, for instance, loads when Claude is assessing code for vulnerabilities.

4. **Package the result as a plugin.** A plugin bundles skills, hooks and MCP configurations into one installable package. An engineer who installs it on day one gets the context and capabilities that existing users have, and updates can go out through managed marketplaces.

5. **Connect MCP servers.** They link Claude to internal tools, data sources and APIs it can't otherwise reach. Anthropic reports that the most sophisticated teams exposed structured search as a tool Claude can call directly.

Two further capabilities, language server protocol (LSP) integrations and subagents, round out the setup.